The prefix hierarchy of the Claude API prompt cache runs `tools` → `system` → `messages`. A change at any level invalidates that level along with everything that follows it. Tool definitions occupy the first level, so modifying one invalidates the entire cache: the tools cache, the system cache and the messages cache are all lost with that edit.